**One turn, four calls: how the Python client treats each**

Picture a Claude Managed Agents session (beta) driven by Anthropic's reference custom tool loop, which needs Python 3.11 or later and `anthropic` 2.19.0 or later. Four tool calls appear during a turn.

**A built-in tool, state `allow`.** The event is `agent.tool_use`. The client executes nothing, because it runs custom tools only. When `agent.tool_result` arrives, its `tool_use_id` marks the call `"closed"`.

**An MCP tool, state `ask`.** For this `agent.mcp_tool_use`, the client prompts the user and sends a confirmation, which is all it ever does for MCP and built-in calls. The closing event is `agent.mcp_tool_result`, matched through `mcp_tool_use_id`.

**A custom tool, `lookup_order`, state `allow`.** This `agent.custom_tool_use` runs on the client and throws an exception. The loop catches it and reports the failure; `call_tool` is your async dispatcher and `send` is the loop's wrapper around `sessions.events.send`:

```python
is_error = False
try:
    text = await call_tool(call.name, call.input)
except Exception as error:
    text, is_error = f"Tool failed: {error}", True
await send(
    {
        "type": "user.custom_tool_result",
        "custom_tool_use_id": call.id,
        "content": [{"type": "text", "text": text or "(no output)"}],
        "is_error": is_error,
    }
)
```

The loop keeps going. Had the tool returned an empty string, the text would be `(no output)`. When this result event is seen in the session, `custom_tool_use_id` closes the call, and a closed call is neither prompted for nor run again.

**A subagent's call, state `ask`.** While the prompt is open, the server closes the call, and the stream shows only `session.thread_status_terminated`. The loop removes every call carrying that `session_thread_id`, which cancels the prompt. A `session.thread_status_idle` has the same effect unless its stop reason is `requires_action`.